**Building the second request for a different model**

Resending a refused request unchanged doesn't hand the turn to another model, so three fields need attention. Drop `fallbacks` from the request. Point `model` at a model permitted for a fallback credit retry, since not just any model qualifies. Put the token from the refusal in `resumption.token`. The new request must be sent within 5 minutes. This procedure belongs to Resumable Messages, a Claude API beta, and it applies when the refusal's `stop_details.resumption.type` reads `available_on_other_model`.